A corporate trainer is preparing course handouts on an AI tool for slides and spreadsheets, and she worries about how quickly her screenshots will go stale.

For Genspark, Anthropic's customer story gives a rough guide. At the time it was written, the company had been shipping major versions of its product, AI Workspace, on a roughly two-month cadence. Version 3.0 was the most recent release, and 4.0 was already in planning. A team of roughly 50 engineers kept that pace, producing the company's code through AI tools.

The trainer can use the cadence to plan reviews of her material about every two months. She should treat the version numbers as a snapshot from the time of the story and check which release is current before printing.